**Does every git-based plugin entry require users to have an account? My plugin repos are public anyway.**

No. When a marketplace entry uses a `url` or `git-subdir` source, the repository is public, and the entry is written with an `https://` URL, Claude Code clones it over HTTPS with no credentials at all. Users who have never signed up with a git host can install those plugins. How you write the address matters, though. A `github` source, or a `git-subdir` source in `owner/repo` shorthand, is handled differently, and users lacking a GitHub SSH key should set `CLAUDE_CODE_PLUGIN_PREFER_HTTPS=1` for those. For the fewest setup steps, spell out the full `https://` URL.